**Q: Paging thresholds in the On-Call Kit belong in git rather than in a Slack message, correct? And how do I decide for other settings?**

Correct. Paging thresholds count as policy in Anthropic's On-Call Kit, so they live in git, in `ONCALL.md`.

For anything else, the kit offers a rule of thumb. If the thing decides *when* or *where* work runs, it is a routine, which is a scheduled instruction that lives in the Slack channel and can be changed by saying so there. If it decides *how* the work is done, and you would want a review before it changes, it is a file in the repository.